**Admin or Billing: who approves a Linked billing connection**

The Admin and Billing roles are the ones that can approve a connection for a customer's Claude organization in Linked billing, the beta feature that lets an OAuth app bill Claude API usage to that organization. Before real customers link, the app's product should tell them about this role requirement. It should also show, beside the link button, which account in the product is being linked, and ask customers to check the Claude account that the approval page displays.